**Is MacArthur's group trying to automate clinical curators out of genetic diagnosis?**

No. Professor Daniel MacArthur of the Centre for Population Genomics, a joint initiative of the Garvan Institute and the Murdoch Children's Research Institute, told Anthropic that the goal is not to replace expert human labor. The aim is to let clinical curators make more sense of more data at the right time. He said the power of tools like Claude lies in weaving different complex types of information together in ways that human experts can instantly use, with easy approaches to validate against the evidence. His team's view, he said, is that "the model of AI tools empowering human expertise is the only way to make this work at scale."